**Multi-line prompts in links and bundled plugin commands**

A prompt spanning several lines could not be passed in a Claude Code deep link while the encoded newline `%0A` was being rejected. Release 2.1.91 lifted that restriction for links of the form `claude-cli://open?q=`. Plugin authors who wanted to ship their own executables and have the Bash tool call them as bare commands were served by the same version, which lets them place those files under `bin/`.